**Defining an enum for `subscription_type` in my Claude Code Analytics API client. I've got pro, max, team, enterprise. Complete?**

That list has two values too many and lacks the empty case. The `subscription_type` dimension holds the subscription type reported with the usage, and its values are `enterprise` and `team`. When no subscription type exists, the field is `null`, so make it nullable. In TypeScript:

```typescript
type SubscriptionType = "enterprise" | "team" | null;
```

A record with no subscription type can look like this excerpt:

```json
{ "customer_type": "api", "subscription_type": null }
```

Keep it separate from `customer_type`, another dimension with its own two values, `api` and `subscription`. A `null` in `subscription_type` is a valid value that your parser should accept.